# Notion, Filesystem, Memory and Exa MCP Compared

The claude-automation-recommender skill belongs to the claude-code-setup plugin in anthropics/claude-plugins-official. It keeps a reference of MCP (Model Context Protocol) servers, which connect Claude to external tools and services. Four of its entries deal with information, and they differ in where that information sits.

| Server | Best for, according to the reference | Recommended when |
|---|---|---|
| Notion MCP | A Notion workspace used for documentation | Notion holds the docs, a knowledge base or meeting notes |
| Filesystem MCP | Enhanced file operations beyond built-in tools | Work involves complex file operations, file watching or advanced search |
| Memory MCP | Persistent memory across sessions | Long-running projects, user preferences or learning patterns are involved |
| Exa MCP | Web search and research | There are research tasks, competitive analysis or documentation gaps |

Three of the four involve some kind of search. With Notion MCP the target is documentation in a knowledge base, alongside reading and updating pages and creating summaries for meeting notes. Filesystem MCP's advanced search uses custom patterns, and its other examples are batch processing and monitoring changes to files. Exa MCP, which the reference places under AI & ML, searches the web: it is suggested for finding current information, for market research, and for finding examples where documentation has gaps.

Memory MCP is the entry about retention over time. Its examples are remembering context on a long-running project, storing settings as user preferences, and building knowledge from patterns. Among these four entries it is the only one with a value statement, which reads: "Claude remembers project context, decisions, and patterns across conversations."